**Can I forward something Claude for Financial Advisors drafted straight to my client?**

Not before it has gone through whatever review and approval your firm requires. Anthropic's disclosure for the plugin says outputs are not intended for direct distribution to clients, investors or the public without that step. A second condition concerns material that comes from outside Anthropic: content obtained from third-party providers remains subject to the applicable third-party terms and restrictions. The plugin draws live data from outside systems through third-party connectors, so provider content that ends up in a draft still carries those terms.